The OS identity broker is the operating system's built-in Microsoft sign-in component, which Claude Desktop on 3P can use for Microsoft Entra ID sign-in. It keeps a diagnostic log of its own, written outside the Claude Desktop app. Where that log lives depends on the platform. On Windows, where the broker is Web Account Manager (WAM), its events appear in Event Viewer. On macOS, the Intune Company Portal app, which provides the broker together with the Microsoft Enterprise SSO plug-in, writes to the unified log.